About 70% or 80% of the code used to come from the model, with the share depending on which model it was, and the last-mile edits had to be made by hand in an integrated development environment (IDE). Losing the need for that final editing step was the biggest change, according to the person describing this workflow as his own: Boris Cherny, the creator of Claude Code, speaking with Niklas Gustavsson in the Office Hours interview with Spotify.